Tone at the top and the code of conduct, a company's risk assessment process, the audit committee's oversight of financial reporting, and the internal audit function with its activities share one trait: each works at the level of the organization and bears on many processes. For SOX 404 purposes, all four appear as examples of entity-level controls in `audit-support`, a skill within the finance plugin that Anthropic publishes in its `knowledge-work-plugins` GitHub repository.